**Q: Claude Code hangs for a few seconds at launch in screen reader mode. Bug?**

No, the pause is deliberate. In screen reader mode, the first line Claude Code prints is a confirmation such as `[Screen Reader Mode: on via flag]`. It then waits 3 seconds before drawing the prompt so that your screen reader can finish speaking that line. Pressing any key ends the wait early. If 3 seconds is too long or too short for you, set the `CLAUDE_AX_STARTUP_QUIET_MS` environment variable to change the length of the wait. That variable requires Claude Code v2.1.217 or later.